**Where to set `forceRemoteSettingsRefresh`**

`forceRemoteSettingsRefresh` belongs in the runner image's `managed-settings.json` for a Claude Code self-hosted environment, even when it's also set in the claude.ai admin console. The key stops a session from starting if its server-managed settings fetch fails. A new session has no cached copy of those settings, so a console-only value hasn't reached it yet. If the fetch then fails, the session runs without the settings until a later fetch succeeds. Omit the key on runners serving Claude Tag channel sessions. Self-hosted environments are in public beta on Team and Enterprise plans.